**A stored comment that no member can read**

The claude.ai Security posture page, the report downloaded from it, and the Compliance API can all fail to reveal an attestation comment that still exists. This happens in an organization whose data-handling settings prevent it from saving comments, when the comment was saved before those settings applied. The text has not been deleted and remains with its attestation, yet no member has a route to reading it through any of the three. Such a comment is a hidden comment.